An administrator tidying up a Claude Platform organization will find one workspace that refuses a new name and cannot be archived or deleted. That one is the default workspace, and it exists in every organization, whether or not additional workspaces have been created. An organization that wants purpose-specific names, such as "Production - Customer Chatbot", applies them to additional workspaces that it creates, since the default workspace keeps the name it has.